The **API keys** page in the Claude Console lists Developer API keys, the keys that work with the APIs that call Claude. The Console labels such a key simply "API key", without the word "Developer". Console Admin API keys, which manage the organization, have a separate home: they are created on the Admin keys page at `platform.claude.com/keys/admin-keys`.